# Worked example: triaging three 503s from one Compliance API run

A nightly job lists local sessions (sessions that run on users' machines) through the Compliance API, then deletes two projects in the new projects experience. Its log shows three 503 responses, each of type `overloaded_error`.

**First response, from the local session list endpoint.** The message is "The local-sessions index is temporarily unavailable. Try again shortly." Listings were briefly out of reach owing to load or a backend condition, which is transient. No data came back, so the job repeats the request with the same `page` value under exponential backoff. The third attempt succeeds. Had a local session 503 like this one recurred across runs, the team would send the `request-id` response header to its Anthropic representative. One exception applies: when a customer-managed encryption key is behind a recurring `Captured content` error, escalation is right only if the error continues while that key is usable. Service-wide incidents appear at status.anthropic.com.

**Second response, from `DELETE /v1/compliance/apps/projects/{project_id}`.** Here `error.details.error_code` is `deletion_not_run`, and the message says "The delete was not run, and nothing was deleted." The same code can come from `DELETE /v1/compliance/apps/chats/files/{claude_file_id}` on a file of such a project. The `x-should-retry` header is `true`, so the job retries with exponential backoff and allows for a condition that may last a while.

**Third response, from the other project's delete.** The code is again `deletion_not_run`, but `x-should-retry` is `false`. Another attempt would get an identical answer, so the job stops. This call removed nothing, although an earlier call for that project might have deleted some sessions or the project itself. The team checks the project, finds the content still needs deleting, and contacts its Anthropic representative with that response's `request-id`.